After a Claude job finishes in GitHub Actions, a tools engineer opens its JSON record to pull out what Claude wrote. She finds no text field at the top of the entries and wonders where the words are.

The file is the execution log of the Claude Code Base Action (`anthropics/claude-code-base-action`), and its path comes from the `execution_file` output. According to a comment in the README's PR review script, the SDK writes top-level events that each have a `type`, and assistant text is nested under `message.content`. Within that array, the text sits in blocks of type `text`.

For an `entry` whose `type` is `'assistant'`, the script collects the text like this:

```js
review = entry.message.content
  .filter((block) => block?.type === 'text' && typeof block.text === 'string')
  .map((block) => block.text)
  .join('\n');
```